Start from the goal when a deep Claude API agent loop keeps piling up large results. If the window is filling, server-side clearing of old tool uses or thinking, called context editing, frees space. If a very long session costs too much, summarize-and-continue, called compaction, can help. Condensing a completed phase in the application is client-side pruning, which breaks later thinking blocks on models running the preserved-thinking check on the conversation as sent. Keeping heavy intermediates away from the parent calls for a subagent. A loop that ends quickly needs none of this agent-loop hygiene, since the extra machinery only adds overhead.